**Q: Short on time. Can I size the Claude API cost levers now and check Anthropic's pages afterwards?**

Fetch first. The Claude API cost-optimization workflow requires two Anthropic pages before anything is sized: the platform guide "Optimizing for cost and intelligence" and the Pricing page. Fetching them is a required step, not background reading.

Per-model prices always come from the Pricing page, never from rates you remember. The guide is one of the published sources of the measured results behind the levers, and per-model figures change with each model release. Where a fetched page differs from a measured figure quoted in the workflow, the page wins. List the pages you fetched, with dates, among the starting assumptions at the top of your report.